**Q: We've got a company event coming up and I'd love hoodies with our branding, but all I really have is our website. If I ask the Merch Maker plugin in Claude, what does it actually do with that?**

A website is enough for it to work from, according to the Merch Maker listing on the Claude marketplace. You tell the plugin what you need, and hoodies for an event is one of the listing's own examples, alongside shirts for a team and a gift with your logo. Merch Maker then suggests products and reads your brand, either from your website or from a logo that you upload. From there it prepares design options on real products, and each option comes with a price.